# Planning review: a batch digest of a 600,000-word archive on Claude Opus 5.6

**Proposal.** Send the whole archive, plus some scanned charts, to Claude Opus 5.6 in one Message Batches API request and ask for a 200k-token digest. The reviewers made four findings.

**The archive is too large for one request.** The author assumed about 750k words per 1M tokens, a ratio that belongs to models from before Claude Opus 4.7. That release introduced the current tokenizer, which packs roughly 555k words (2.5M Unicode characters) into 1M tokens. At that rate 600,000 words is about 1.08M tokens, more than the 1M-token context window of Claude Opus 5.6. The archive must be split.

**The digest length relies on a header that doesn't list this model.** Batch output of up to 300k tokens needs the `output-300k-2026-03-24` beta header, which is supported on Claude Opus 5.5, Opus 5, Sonnet 5.5, Sonnet 5, Haiku 5.5, Opus 4.8, Opus 4.7, Opus 4.6 and Sonnet 4.6. Claude Opus 5.6 is absent, and its stated maximum is 128K tokens, the synchronous Messages API limit. The plan now keeps each reply below 128K.

**The charts are acceptable.** Claude Opus 5.6 reads text and images and writes text. Its reliable knowledge and training data cutoffs are both October 2026.

**Batching halves the bill.** Standard rates are $4 per million input tokens and $20 per million output tokens, and the Batch API discounts both by 50%. About 1.08M input tokens at $2 is $2.16, and 200k output tokens at $10 is $2.00.